What `/claude-api managed-agents-secure` reads falls into three groups. It first fetches the guide "Secure your Managed Agents deployment". Next it reads the Claude Managed Agents (beta) agent, its recent sessions and scheduled deployments, and the environments and vaults they use. Unless you ask it not to, it also searches files in the current folder for text that looks like a secret key, and it lists only the names of matching files. The subcommand belongs to the `claude-api` skill bundled with Claude Code.